After searching the request options for a setting that means "leave the last few exchanges alone," the developer of a dog-training advice app comes up empty. Owners' newest questions keep getting folded into the summary.

No such setting exists on the Claude API. A compaction request, which asks the API to condense a conversation, summarizes every message included in it. Keep-tail compaction (beta) is done in the app's own code: pick a cut point, submit only what comes before it, and retain everything from the cut onward. In Python with `claude-opus-5-6`:

```python
older, recent = history[:cut], history[cut:]
summary = client.beta.messages.create(
    model="claude-opus-5-6",
    max_tokens=16000,
    system=SYSTEM,
    betas=["compact-2026-09-04"],
    messages=older,
    compaction={"type": "summarize"},
)
```

Here `cut` is an index the app chooses, placed where no tool call is left open. The messages in `recent` stay out of this call and are sent later, after the returned summary block.